**Why a sister organization returns "not found"**

Mei, a platform engineer at a university research lab, tries to list the plugin marketplaces of a neighboring department's Anthropic organization by entering that organization's ID. Terraform reports a 404, although the ID is correct.

Her key explains it. In the Anthropic Terraform provider (public beta), the `anthropic_beta_plugin_marketplaces` data source lets a key read a different organization through `organization_id` only when it is a `read:org_audit` or `read:compliance_org_data` key created for all of a parent organization's linked organizations, and then only a child of that parent. Any other key may pass only its own organization's ID, and naming another organization returns a 404.

Mei can set `organization_id` to her own organization's ID, or omit it if her key belongs to an organization. Omitting it is not allowed for a key with no organization of its own: that key must always pass `organization_id`.